One minute is the documented indexing lag for Anthropic's Compliance API Activity Feed and should not be read as loose advice; Security posture activities may need even more time. A window-polling job that ignores the lag fetches a range before everything in it is indexed, then advances `created_at.gte` beyond the missed activities, where later windows cannot reach them. The cause of this silent, permanent loss is a `created_at.lt` placed too close to the present.